**How a paused workflow run differs from its agent**

A workflow run on a self-hosted Claude Managed Agents server doesn't follow its agent out of a pause. If the run paused with the agent, it remains paused after the agent's `status.type` returns to `active`. Its time limit isn't suspended either, as the paused period is counted against it. Continuing the run takes a message, sent to the run's session, in which you ask the agent to resume it.